**A parser that choked on half a cent**

Ingrid, a data engineer at a retail chain, parses members' Claude spending as whole numbers. Her job crashed on the value `"12050.5"`, and on another run it showed a busy analyst at zero.

Both come from `period_to_date_spend` in the spend summary of the Claude API's beta organization endpoints, returned as `spend_summary` by Approve Spend Limit Increase Request. The field is the member's spend so far in the current period, as a non-negative decimal string in the minor unit of `currency` (cents for USD). Metered usage is not rounded to whole cents, so the value may carry up to three decimal places. It also reads `"0"` when the spend reading is temporarily unavailable. Ingrid parses it as a decimal and doesn't treat `"0"` as proof of no spending.